**We email "your weekly report is ready" on `deployment_run.succeeded` from Claude Managed Agents, and people complain there's no report yet. Bug?**

The webhook is doing its job, and the email is attached to the wrong moment. `deployment_run.succeeded` says that a scheduled run created its session. It makes no statement about the agent's work inside that session being done.

To follow the work, take `data.deployment_run_id` from the event, fetch that deployment run, and read its `session_id`. Then subscribe to that session's events. Among the session webhooks, `session.status_idled` reports an agent awaiting input or paused at its budget, and `session.status_terminated` reports the end of a session, whether on completion or on error. Check the session's current state before telling anyone that the report exists.